**Admin briefing: Trusted organizations for sandboxes**

This setting in Claude Managed Agents (beta) exists for sandbox code that has to use credentials owned by an organization other than the session's organization, meaning the one that runs the session.

| Question | Answer |
| --- | --- |
| What does it allow? | The listed organization's access tokens and API keys work in your sandboxes, as your own organization's do. |
| Who can add an entry? | Someone with the admin role in the session's organization. |
| Where? | The Security page of the Claude Console, by organization ID. |
| How many? | Up to 20. |
| What must the other side do? | Nothing. |
| When does it apply? | In new sessions. Sandboxes already running don't get it. |

**Eligibility.** The list isn't available when any one of these describes the session's organization: HIPAA readiness is turned on, it is on Claude Platform on AWS, it is on Claude Models on Google Cloud (Anthropic managed), or it belongs to a K-12 school or district. Such an organization moves the calls out of the sandbox instead.

**What approval accepts.** Malicious code in a sandbox can send your data to a trusted organization, so an entry is appropriate only for an organization that you trust with everything your sandboxes contain. Calls made with its credentials are subject to its own settings for data retention, encryption and region. The agent's tool settings, approvals and budget have no effect on them.

**What approval doesn't solve.** Developers still have to relocate two kinds of calls from `limited` cloud sandboxes: those that fail with a key from any organization, and those that trigger a Claude Code routine in another organization, trusted or not.